An IT coordinator at a school district is cataloguing the parts of Anthropic's productivity plugin, from the anthropics/knowledge-work-plugins repository, before showing it to staff. For each part he wants to note whether people call it up themselves.

For the memory-management skill, the answer is in the frontmatter, the block of settings at the top of its SKILL.md file. Two of its lines read:

```
name: memory-management
user-invocable: false
```

The skill is marked `user-invocable: false`. Its description in the same frontmatter calls it a two-tier memory system, with `CLAUDE.md` for working memory and a `memory/` directory for the full knowledge base. The plugin's README lists the commands separately: `/start` initializes tasks and memory and opens the dashboard, and `/update` triages stale items and checks memory for gaps.